In a busy Slack channel for a product launch, Marcus notices that Claude no longer seems to follow the conversation. People post updates without mentioning it, and it does not react. He wonders whether someone removed it or whether something broke.

Claude Tag has a command that answers this. Marcus posts it in the channel:

```
@Claude !status
```

The Claude Code 2.1.292 release (October 6, 2026) improved `@Claude !status` in a channel to say when Claude has stopped reading the channel's untagged messages, meaning the ones that do not mention Claude. The reply also gives the reason and explains that an @-mention starts it reading again. If the status shows that Claude has stopped reading, Marcus mentions `@Claude` in a message, and Claude starts reading the channel again.